**Who actually holds the keystrokes and screen captures from a Claude computer use run, and how does that relate to zero data retention?**

You do. Computer use is a client-side tool, so screenshots, mouse actions, keyboard inputs, and any files involved in a session are captured and stored in your environment, not by Anthropic. Because your application controls where and how that data is stored, the tool is eligible for zero data retention (ZDR), though restrictions apply to Covered Models. Storage and processing are separate matters. Anthropic does process the screenshot images and action requests in real time as part of each API call, and retention for those API requests is governed by the API and data retention policy.